**I've been asked to record our `wag` credentials ahead of a self-hosted Claude Managed Agents rollback. Which identity should run that job?**

Pick a caller that can read every vault. A caller with the `admin` role is one example.

The requirement follows from the scope of the task. Before rolling back an upgrade on a server that uses workload authorization grants (beta), you save the API's record of each active `wag` credential, and those credentials live in vaults. A `wag` credential is the vault entry that names an MCP server URL, and optionally a scope, for which your server gets an agent's OAuth access token. A caller with narrower read access would leave some active credentials unrecorded.